**Page size in MCP pagination**

Page size, the number of items in one chunk of a paginated list, is determined by the server in the Model Context Protocol (MCP). The 2026-07-28 specification attaches a strict requirement to this: clients MUST NOT assume a fixed page size. An MCP client calling `tools/list` or `resources/list` therefore works with however many items each response happens to contain.